A technical writer built a small tool in which Claude opens, creates and edits draft files during code execution. Its activity feed prints "file edited" for every step, even when Claude only looked at a file or the step failed.

The beta Claude Messages API separates these cases. A `text_editor_code_execution_tool_result` content block has a `content` field with four possible shapes: a view result, a create result, a str_replace result, or a `text_editor_code_execution_tool_result_error`. The error object's `error_code` is one of `invalid_tool_input`, `unavailable`, `too_many_requests`, `execution_time_exceeded` or `file_not_found`, and it also has an `error_message` that may be null. The feed can branch on the inner `type`, starting with failures. In JavaScript, on the parsed block:

```javascript
const c = block.content;
if (c.type === "text_editor_code_execution_tool_result_error") {
  console.log("Failed:", c.error_code, c.error_message ?? "");
} else {
  console.log("Result:", c.type);
}
```